The International Rescue Committee (IRC) used Claude to create a customized visualization template, rendered as a single HTML file, working from a list of 15 core indicators supplied by its Burkina Faso team. The offline HTML dashboards that resulted cover more than 15 core health and reproductive health indicators. They required no changes to how Ministry of Health facilities collect data.